**Q: How do I split Claude Code usage by terminal vs. VS Code vs. desktop vs. Slack?**

Group on `app.entrypoint`, the OpenTelemetry attribute that records how a Claude Code session was launched. It is off by default, so set `OTEL_METRICS_INCLUDE_ENTRYPOINT=true` first.

Values include `cli`, `sdk-cli`, `sdk-ts`, `sdk-py` and `claude-vscode`. Claude Desktop Code tab sessions outside the cloud report `claude-desktop`, and the same sessions on a third-party deployment report `claude-desktop-3p`. Claude Tag sessions report `claude-in-slack`.

Cloud sessions have their own values, which include `remote`. A cloud session started from Claude Desktop shows `remote_desktop`, and one started from the mobile app shows `remote_mobile`, so a desktop total built only on `claude-desktop` leaves out cloud sessions started there.